**`identity_token_provider` and its names in other Anthropic SDKs**

`identity_token_provider` is the Anthropic Python SDK option that supplies the identity token for Workload Identity Federation, the mechanism in which a workload exchanges a signed OIDC token to authenticate to the Claude API. The other SDKs spell the same option differently:

| SDK | Option |
|---|---|
| Python | `identity_token_provider` |
| TypeScript | `identityTokenProvider` |
| PHP | `identityProvider` |
| C# | `IdentityTokenProvider` |
| Go | `option.WithFederationTokenProvider()` |
| Java | `IdentityTokenConfig` |
| Rust | `.identity_token()` |

On AWS, the result of STS `GetWebIdentityToken` goes through this option.